**The `.ssh` folder on Windows for Claude Science SSH connections**

The `.ssh` folder in your Windows user folder is where your SSH key needs to be when you connect a machine to Claude Science over SSH from the Claude desktop app on Windows. The app doesn't use SSH keys or SSH config stored inside Windows Subsystem for Linux (WSL). If your key currently lives inside WSL, copy it to that Windows folder so the app can use it for the connection.